"Faster to build, easier to iterate, and simpler to debug" is how Caylent's team described its Accelerate delivery system after moving orchestration logic out of application code and into prompts, with each agent's behavior written directly in markdown. The AWS consultancy passed over heavier orchestration frameworks because they brought abstraction its pipelines had no use for. The tool that allowed the markdown approach was the Claude Agent SDK.